Robustness, section 4 of the dossier template in Anthropic's binder-gauntlet skill for de novo miniprotein binders, reports three things for each design. The first is pose persistence across seeds/models, expressed as a contact-persistence fraction and a pose RMSD spread. The second is the self-association co-fold result, and the third is the monomer refold pLDDT/RMSD. For the lead designs it adds proposed binding-dead mutant(s) together with their re-predicted scores.